**`MCP_GITHUB_TOKEN` and `MCP_PRIVATE_KEY`**

`MCP_GITHUB_TOKEN` and `MCP_PRIVATE_KEY` are the GitHub Actions secrets used to log in to the MCP Registry, which is in preview. `MCP_GITHUB_TOKEN` holds a GitHub Personal Access Token (PAT) and serves PAT authentication. `MCP_PRIVATE_KEY` holds your Ed25519 private key and serves DNS authentication. A workflow that authenticates with GitHub OIDC uses neither, since that method requires no dedicated secret.

```yaml
run: ./mcp-publisher login github --token ${{ secrets.MCP_GITHUB_TOKEN }}
```

```yaml
run: ./mcp-publisher login dns --domain example.com --private-key ${{ secrets.MCP_PRIVATE_KEY }}
```

Replace `example.com` with your domain.